Typing out a JSON description of each function's arguments has become the slowest part of extending a pet-boarding assistant. The developer already states those arguments in Python type hints and resents writing them again.

The Anthropic Python SDK offers the `@beta_tool` decorator, imported with `from anthropic import beta_tool`. It converts an ordinary function into a tool that the tool runner (the SDK's built-in tool-use loop) can execute, and it derives the input schema from the function's signature. The hand-written `input_schema`, the JSON Schema object describing a tool's arguments, is no longer needed.

```python
import json

from anthropic import beta_tool


@beta_tool
def check_kennel_space(date: str) -> str:
    """Report how many kennels are free on a given date.

    Args:
        date: Date in YYYY-MM-DD format.
    """
    return json.dumps({"date": date, "free_kennels": 3})
```

The decorated function is then listed directly, as `tools=[check_kennel_space]`, in a call to `client.beta.messages.tool_runner()`, which is in the beta messages namespace.